An auction house collaborates with outside shipping partners, and staff paste Slack IDs into an admin form to view Claude's settings. The developer wants two error messages, one for "you mistyped this" and one for "this belongs to another company".

The Claude Tag API, in beta for Claude Enterprise organizations only, doesn't supply that distinction. A Slack channel or workspace that the organization doesn't own returns the same `404` as one that doesn't exist.

Ownership comes from a connection: an organization owner connects a Slack workspace in claude.ai, and while that connection is active, the organization owns the workspace and its channels. A partner's workspace that has no such connection looks, in the response, exactly like a typo.

The form should show a single message covering both causes. In a lookup by Slack ID, `404` can also mean an Enterprise Grid workspace that isn't set up yet.